For a conference panel on whether test scores predict real performance, a moderator wants a practitioner's view in his own words. Dustin Hillard, CPTO of the managed detection and response provider eSentire, gave one in Anthropic's case study on the company. "Benchmarks measure whether a model can solve a known problem in a controlled environment," he said. "We needed Claude to solve unknown problems in live customer environments, thousands of times a day, with expert-level depth on every single one. That's a fundamentally different challenge, and Opus 4.6 is meeting it." Hillard also described what changed at eSentire: "Before agentic investigations, we had to choose between depth and speed." Now, he said, every investigation gets the deep analytical rigor the company's best experts would apply.